**Why a private DM needs no permission step but a group DM does**

A one-to-one Slack DM with Claude runs on your own claude.ai account, so the tools you connected there, such as email or a calendar, are in effect without an extra allow step. A group DM works differently: Claude waits for your permission, and other participants' requests can't use your tools. Both cases describe how Claude Tag applies your personal connectors.